After swapping the model ID to Claude Opus 5.5, the developer of a budgeting app sees every request fail with a 400 error. The requests still carry the thinking setting written for the previous model: `thinking: {"type": "enabled"}`.

Claude models with preserved thinking, the feature that determines which earlier thinking blocks a model can use, reject that type. Opus 5.5, Claude Sonnet 5.6, and Claude Haiku 5.5 are among them. When a conversation moves to such a model, send `"adaptive"` instead:

```json
"thinking": {"type": "adaptive"}
```

Omitting `thinking` altogether works too, because these models then use adaptive thinking.

Two other values need attention during a switch. If your requests set `"disabled"` or `"between_tools"`, confirm that the new model accepts that thinking type before you move, since a type the model doesn't accept causes a 400 error.